The `password` key is one of three places where a database password may go for self-hosted Claude Managed Agents; the others are after the username in a URL and in `PGPASSWORD`. Never put `password=` inside another value. In a `key=value` connection string, wrap the password in single quotes if another key follows `password` or `sslpassword`, and escape any quote or backslash in it with a backslash. These rules hold whichever release you upgrade from, and the server starts only if they are met.

```text
password='it\'s' sslmode=require
```